**Q: The requirement that made us opt out of Claude's global routing no longer applies. What's the upside of going back, and what do I flip?**

Global routing offers better performance and availability, because inference may run in any available geography. Migration from the legacy opt-out left your workspace with `"us"` as both the only allowed geo and the default, so two settings need updating:

1. Include `"global"` in `allowed_inference_geos`.
2. Set `default_inference_geo` to `"global"`.

In the Claude Console, open `platform.claude.com/data-controls/residency`, select the workspace, change the **Allowed** and **Default** menus under **Inference geo**, then click **Save** and **Confirm**. If the menus are missing or disabled, ask an organization admin. Make this change only if your data residency requirements have actually changed.